Before sending Claude API requests that are meant to involve no thinking, a developer should confirm that the chosen model can run that way, since the answer depends on the model. The Models API is the place to check it. How to do that check, along with each model's thinking configuration, is written up at `https://platform.claude.com/docs/en/build-with-claude/thinking.md`.